# Worked example: upgrading an Amazon Bedrock service to v1 of the Anthropic Python SDK

A small service runs on Python 3.9 with a `0.x` release of the `anthropic` package. It reaches Claude through `AnthropicBedrock`, the SDK's Bedrock client, has no AWS region configured, sets `temperature=` on its message calls, and logs the `amazon-bedrock-invocationMetrics` streaming event.

The first job is the runtime. Version 1 supports Python 3.10 and later, so the team upgrades Python and then installs `"anthropic>=1,<2"`.

At startup the service now fails with a `ValueError`. Earlier releases logged a warning and fell back to `us-east-1` when they found no region, whereas `AnthropicBedrock` and `AsyncAnthropicBedrock` in v1 raise at construction time. The region is looked up in this order: the `aws_region=` argument, the `AWS_REGION` or `AWS_DEFAULT_REGION` environment variables, and the boto3 session configuration for the given `aws_profile`. The team makes its old implicit region explicit:

```python
client = AnthropicBedrock(aws_region="us-east-1")
```

Exporting `AWS_REGION` would have fixed it as well.

Next come the sampling arguments. `temperature=`, `top_p=` and `top_k=` must be removed from message methods in v1. Where an older model still needs one, the value travels in `extra_body`:

```python
client.messages.create(..., extra_body={"temperature": ...})
```

Finally, the metrics log stays empty. The SDK used to yield all streaming events that Bedrock returned, and v1 skips unknown ones. The invocation metrics event is the only known case, and since the team relied on it, they open an issue to tell the SDK maintainers, as users of that event are asked to do.